A support lead at a furniture retailer has one angry message about a late delivery and suspects there are more, but keyword searches miss customers who described the problem in other words. Claude's Databricks integration fits this job through AI Search (formerly Vector Search), semantic indexes built on an organization's documents and datasets that match on meaning even when exact keywords differ.

To get pattern matching, phrase the request with "find similar" language. The lead can paste the message and write: "Find feedback that mentions issues like this complaint." The same style suits a hunt for similar transactions or comparable situations. It depends on the feedback being indexed in the Databricks workspace and on the AI Search server being added to Claude as a connector.